Custom t-shirts, storefront signs, premium packaging and marketing materials are the examples of printed products that one Claude marketplace listing offers to small businesses. The company behind that plugin listing is VistaPrint, which names two means of getting from an idea to a finished item: digital tools that it describes as easy to use, and expert design support.